**A mistaken shortcut:** The old server chart for self-hosted Claude Managed Agents deployed cleanly on Kubernetes. One more `helm upgrade` covers all three of our sandbox environments, correct?

**Answer:** You need three runs, one for each environment. Now that Helm has succeeded for the server, deploy the old sandbox chart to every environment with its own Helm release name, namespace and sandbox values file. For an environment with the release name `cma`, the namespace `cma` and the file `cma-values.yaml`, the command is:

```bash
helm upgrade cma kubernetes/chart --namespace cma -f cma-values.yaml --wait
```

Run it in the terminal that's in the old archive's top directory, which is where the old sandbox values files belong.